**Policy error when adding a marketplace from a GHES URL**

You add a plugin marketplace, one of the catalogs Claude Code installs plugins from, using a GitHub Enterprise Server (GHES) URL, and the result is a policy error. The error tells you that your organization limits which marketplace sources are allowed. Resolving it is an admin's job, so contact one and ask them to cover that GHES host with a `hostPattern`.